A logistics analyst writes to-dos that an outsider couldn't parse, and she wonders whether Claude will guess at the meanings. The `start` skill in Anthropic's productivity plugin has Claude ask. During memory bootstrap, the first-run step that builds memory from her task list, Claude analyzes each task for names that might be nicknames, acronyms or abbreviations, project references or codenames, and internal terms or jargon. It then decodes them interactively, as in the skill's example:

```
Task: "Send PSR to Todd re: Phoenix blockers"

I see some terms I want to make sure I understand:

1. **PSR** - What does this stand for?
2. **Todd** - Who is Todd? (full name, role)
3. **Phoenix** - Is this a project codename? What's it about?
```

Claude continues through each task and asks only about terms not already decoded, so the analyst explains a recurring acronym once.